Diego has written a C++ class that handles incoming picture frames for a sports coaching tool on Windows. What he lacks is the link between that class and one particular athlete's camera feed.

In the Zoom Video SDK for Windows, that link is a subscription to the user's video pipe. The samples guide in the Zoom plugin for Claude shows it under VSDK_getRawVideo:

```cpp
IZoomVideoSDKRawDataPipe* pipe = user->GetVideoPipe();
pipe->subscribe(ZoomVideoSDKResolution_720P, videoCapture);
```

The first line gets the raw data pipe from the `user` whose video is wanted. The second subscribes to it with two arguments: a resolution, here `ZoomVideoSDKResolution_720P`, and `videoCapture`, an object that implements `IZoomVideoSDKRawDataPipeDelegate`. That delegate overrides `onRawDataFrameReceived(YUVRawDataI420* data)`, the callback in which raw YUV420 frames are read, so Diego's class must implement the same interface before he passes it to `subscribe`.